**One span per request, one span per tool use**

Consider an agent that sends several requests to Claude and lets the SDK's tool runner execute tools between them. Its developer wants each request and each tool run to show up separately, underneath the agent's own trace, in the team's observability platform. The feature for this is OpenTelemetry tracing in the Anthropic SDK. With it, the SDK can emit a span (a record of one operation) per request sent and per tool use that the tool runner runs.